Keeping the project welcoming and inclusive for everyone who contributes is the stated aim behind the code of conduct for Anthropic's Computer Use Demo quickstart. To that end, people are asked to keep every interaction respectful and constructive. Anyone looking for this request, along with the steps and rules for submitting changes to the demo, will find it in `CONTRIBUTING.md` inside the `computer-use-demo` directory of the `anthropics/claude-quickstarts` repository on GitHub.